Registration entries are among the SPIFFE-side prerequisites for Workload Identity Federation (WIF) with the Claude API: the workloads that need to call the API must have them. The SPIFFE deployment, such as SPIRE Server and Agent, must also already be issuing workload identities. Finally, those workloads need access to JWT-SVIDs, the signed JSON Web Token form of a SPIFFE identity, because WIF does not take X.509-SVIDs.